**My PowerShell hook needs to call a `.ps1` file inside the project. I put the path in single quotes and the placeholder wasn't filled in. What's the right syntax?**

The single quotes are the cause. PowerShell doesn't expand variables in single-quoted strings, so Claude Code path placeholders like `${CLAUDE_PROJECT_DIR}` work only inside double-quoted ones.

In a PowerShell shell-form hook command, you can refer to the project root as either `${CLAUDE_PROJECT_DIR}` or `$env:CLAUDE_PROJECT_DIR`. This `settings.json` hook uses the second spelling:

```json
{
  "type": "command",
  "shell": "powershell",
  "command": "& \"$env:CLAUDE_PROJECT_DIR\\.claude\\hooks\\check.ps1\""
}
```

The inner double quotes and the backslashes are escaped because the command sits in a JSON string. Avoid the bare `$CLAUDE_PROJECT_DIR` spelling, which PowerShell resolves to `$null`.